Developers who build on top of Infrahub and work in Claude Code have a plugin aimed at that task. The Claude plugin marketplace on claude.com lists it, and supporting development on Infrahub is the job its listing gives it. To find the entry, look under the marketplace's plugins for the Claude Code plugin called simply Infrahub.